**How do I test a Python MCP server before finalizing it, per the mcp-builder skill?**

Work through the four items in the Testing group of the quality checklist in Anthropic's mcp-builder Python MCP guide. First, confirm that the server runs successfully with this command, where `your_server.py` stands for your own file:

```
python your_server.py --help
```

Second, verify that all imports resolve correctly. Third, make sample tool calls and check that they work as expected. Fourth, try error scenarios and confirm that they are handled gracefully. A clean `--help` run therefore covers only the start of testing, since the checklist also expects you to exercise the tools with both working calls and failing ones.